**Q: I found Anthropic's Privacy Center article "Can you delete data that I sent via API?" Our company calls the Anthropic API, and I also have a personal Claude Pro account. Does the article apply to both?**

It applies to your company's API use, but not to your Pro account. The article covers Anthropic's commercial products, such as Claude for Work and the Anthropic API. It says that ad hoc (one-off) deletion is not supported for paid API customers, and that API data is not used for training unless an agreement with Anthropic states otherwise.

Consumer products are handled in separate guidance. Those include Claude Free, Pro and Max, and Claude Code when used from accounts on those plans, so your personal Pro account belongs there.